# Troubleshooting: security-guidance reviews in Claude Code are missing or shallower than expected

The security-guidance plugin runs a pattern check after each file edit, a model review when a turn ends, and an agentic review when Claude commits or pushes. Match your symptom below.

**Pattern warnings appear, but turn and commit reviews never do.** Confirm that the working directory is inside a git repository. Those two reviews compare changes against git state, and outside a repository they skip with no message. The pattern check has no such dependency.

**A one-time notice mentions Python.** The interpreter available to the plugin predates 3.10. Python 3.7 is the plugin's minimum, but the agentic commit review needs 3.10 or later. With first-party authentication, the commit review drops to a single-shot review. The plugin tries the versioned commands `python3.13` down to `python3.10` first and only then `python3`, `python` and `py -3`, so check which of those names are on your `PATH`.

**The commit review is single-shot although Python is recent.** A failed install of the Claude Agent SDK produces the same fallback.

**No model-backed review runs on Amazon Bedrock or Google Cloud's Agent Platform.** On a third-party provider, all model-backed reviews depend on the SDK and on Python 3.10 or later. If either is lacking, they skip instead of falling back.

**Reviews are absent in a Claude desktop app SSH session.** The reviews are hooks, which Desktop does not always forward from your computer. Install the plugin on the remote machine, satisfy the Python and git prerequisites there, and open a new session. Look for the plugin's log on that remote machine.